Before a customer call, an account executive asks Claude to help her prepare, then realizes that everything she knows about the customer is stored in her company's sales system and not in the chat.

When that system is Salesforce, the Claude Marketplace features an offering aimed at this gap, called Salesforce in Claude. Its description reads: "Bring Salesforce data and intelligence into every conversation." The point is that Salesforce information becomes part of her conversations with Claude. She can find Salesforce in Claude at claude.com/marketplace, the site where teams add plugins, buy agents and products from Anthropic's partners, and find service partners.